A fitness startup's product manager, Lena, wants her Windows app to analyze a trainee's movements with a machine-learning model and also place coach and trainee in one combined picture. She asks whether the Zoom Video SDK lets her team touch the video itself.

The Zoom plugin's Windows Video SDK guide, in Anthropic's knowledge-work-plugins repository, points to the Raw Data Pipe, the path in which the app receives frames and renders them on its own. The guide lists five advantages: full access to raw YUV frames, custom video effects, AI/ML processing, recording to custom formats, and compositing of multiple streams. Lena's two wishes match the third and fifth. Her developers subscribe with a delegate that receives each frame:

```cpp
IZoomVideoSDKRawDataPipe* pipe = user->GetVideoPipe();
VideoRenderer* renderer = new VideoRenderer();
pipe->subscribe(ZoomVideoSDKResolution_720P, renderer);
```

Here `VideoRenderer` is the app's class implementing `IZoomVideoSDKRawDataPipeDelegate`.